Aisha, a designer on a MacBook, reports a glitch in her company's Claude app, and the support engineer asks her to send the logs. The engineer uses Windows and tells her to look inside the app's data folder. She opens `~/Library/Application Support/Claude-3p/` and can't find what he describes.

Claude Desktop on third-party (3P) puts its logs in different places by platform. On macOS, they have a directory of their own:

```bash
ls ~/Library/Logs/Claude-3p/
```

On Windows and Linux, the logs are under the application-data directory, which is `%LOCALAPPDATA%\Claude-3p\` on Windows and `~/.config/Claude-3p/` on Linux. The engineer's instruction was right for his machine and for Linux colleagues, while Aisha needs `~/Library/Logs/Claude-3p/`. These directories are separate from those of standard Claude Desktop.